Pseudo-streaming is how a browser microphone experience can be built on Zoom AI Services Scribe. The `scribe` skill in the Zoom plugin for Claude gives four steps:

1. Capture microphone audio in short chunks.
2. Upload each chunk through the async fast-mode wrapper, a request/polling layer around Scribe's synchronous transcription call.
3. Poll for completion.
4. Append chunk transcripts in sequence.

The skill calls this a practical UI pattern for incremental transcript updates and a fallback demo pattern. It is neither the preferred production architecture nor a substitute for `rtms`, the plugin's skill for live media.